**Will the latency workflow ask me to approve every single benchmark run?**

*I assumed `/claude-api latency-optimize` in Claude Code either runs API calls whenever it likes or stops for permission before each one. Which is it?*

Neither describes it. Nothing billed to your Claude API account runs without your approval, but when several timing runs are needed, the workflow gets one budget approved and skips the per-run prompts. A budget you name covers every run inside it and nothing beyond it. If you named one up front, you get only a line stating what will run, how many requests, roughly how long, and which credential variable and base URL it uses. Should you decline the spend or leave the offer unanswered, nothing is billed and the work continues on estimates only.